The grader disagreement bucket of `/claude-api hillclimb`, which sorts leftover failures when tuning a Claude-powered app against a fixed eval stalls, holds two kinds of case. In one, the model's output looks correct to the person reading the transcript, but the grader fails it. In the other, the eval prompt and the grading rubric ask for different things. Either way the repair goes into the grader, and the content of the tuned artifact stays as it is. Every variant is then re-graded from its stored outputs.